**Q: When the scientific-problem-selection skill asks what drives me as a scientist, I figure any honest answer is acceptable. True?**

True, with one qualification. The Optimization Function Selection reference in that skill, part of Anthropic's bio-research plugin, says of its value-system questions that there are no wrong answers but that alignment matters. It spells out three kinds of alignment. The project should match the scientist's value system. The evaluation framework, meaning basic science, technology development, invention or a custom metric, should match the project type. Communication about the work should lead with that framework.